**Counting how many models declined in one turn**

Each model that ran and declined in a Claude API turn leaves one marker in the response's `content` array when refusal fallbacks (beta, parameter `fallbacks`) are on. If `claude-fable-5-2` declines and `claude-opus-4-8` carries on, the marker has the former in `from.model` and the latter in `to.model`. These markers are blocks of type `fallback`. A count of zero is ambiguous, though: sticky turns carry none, so a fallback model may still have served the turn.

```bash
echo "$response" | jq '[.content[] | select(.type == "fallback")] | length'
```